**Q: I asked Claude in Slack to pull an image from ECR and install packages from CodeArtifact. Both fail. Is our role missing a permission?**

Both failures match known limits of Claude Tag's federated agent access, which apply on the hosts in an AWS connection's **Allowed hosts**. Agent Proxy swaps the connection's credential into each request that the connection covers. For Amazon ECR, it replaces the registry password with an AWS signature, so Docker can't log in to the registry. For AWS CodeArtifact, it replaces the CodeArtifact token with an AWS signature, so package managers such as npm and pip can't use CodeArtifact. The cause is the credential replacement itself. This is current behavior and may change.